# Worked example: one agent conversation, tool by tool

A developer has the Managed Agents TypeScript MCP server (`managed-agents/mcp-server-typescript` in anthropics/claude-quickstarts) registered in Claude Code and wants to put a question to one of the workspace's Claude Managed Agents. The server offers nine tools. Eight map 1:1 to Managed Agents endpoints, and one bridges SSE to request/response. The same handlers run whether the transport is stdio or HTTP, so this walk-through holds for both.

1. **Find the agent.** `list_agents` calls `GET /v1/agents`, and `get_agent` calls `GET /v1/agents/{id}` for a single one.
2. **Open a session.** `create_session` calls `POST /v1/sessions`.
3. **Ask the question.** `send_message` calls `POST /v1/sessions/{id}/events`.
4. **Collect the answer.** `wait_for_idle`, the bridging tool, streams `…/events/stream` until the session is idle. It returns the reply text and why the turn stopped. Steps 3 and 4 are the pair that Claude uses to talk to an agent, whether in Desktop, Code or claude.ai.
5. **Interrupt if needed.** `interrupt` posts to the same endpoint as `send_message`.
6. **Inspect.** `get_session` calls `GET /v1/sessions/{id}`, and `list_events` calls `GET /v1/sessions/{id}/events`.
7. **Archive.** `archive_session` calls `POST /v1/sessions/{id}/archive`.

Now suppose `ALLOWED_AGENT_IDS`, a comma-separated list of agent IDs, names two agents. In step 1, `list_agents` shows those two only, and `get_agent` refuses any other. In step 2, `create_session` refuses an agent outside the list. From step 3 onward, any tool that takes a `session_id` first verifies that the session belongs to one of the two. That check and ID validation live in `src/scope.ts`, which every tool goes through. The README says to set the list before deploying.